Years of wrapping web APIs have made Rosa wary. She has seen response fields that shadow built-in Ruby methods, IDs with special characters that corrupt URLs, and a query value overwritten by a body value with the same name. Before adopting a Claude client for her booking platform, she asks whether she needs her usual defensive layer.

The Anthropic Ruby SDK (anthropic-sdk-ruby) handled each case in version 0.1.0-alpha.1, released on 2025-04-08. It began renaming fields when they collide with Ruby internals. It began escaping path params, the values inserted into a request's URL path. It also added support for query, header and body params that have identical names.

Rosa can leave path escaping to the SDK. She should expect a colliding field to appear in Ruby under a different name than in the API.